**How Claude 3.5 Sonnet graded answers in the Claude Cookbook RAG evaluation**

Claude 3.5 Sonnet, the judge in the recorded end-to-end evaluation of the Claude Cookbook guide "Retrieval augmented generation" (July 2, 2024), graded on substance rather than wording. It compared each answer generated by the retrieval augmented generation (RAG) pipeline with a reference, the Correct Answer. A generated answer was marked correct when it preserved the critical information and did not contradict the reference. Different phrasing, extra detail and the omission of supplementary details did not count against it.